An IT administrator at a property management company gets a request from the leasing team: they want to ask Claude about agreements stored in Ivo. Before saying yes, she needs to know what each person must have and how the link is set up.

The Ivo plugin in the Claude marketplace has specific prerequisites. It requires a paid Ivo account, that account must have Intelligence access, and the user needs permission to the relevant contract rooms in Ivo. To connect, users supply their workspace's MCP URL and sign in through OAuth. Her checklist is therefore short: confirm the paid account, confirm Intelligence access, check that the leasing staff have permission to the rooms holding the leases, and find the workspace's MCP URL for the OAuth connection. With that in place, the team can ask contract questions, compare terms, and retrieve extracted data with supporting quotes.